Spellbook's team has a stated goal for how it uses Claude in the future. According to Anthropic's case study, the team wants Claude to move from reviewing agreements to actually running them. At the time of the case study, Spellbook's Claude-powered review agents handled about 530,000 contracts every month, and the company had recently launched autonomous contract management, which moves agreements through an organization.